**Q: We're rotating our collector's token and dropping an old header at the same time. How do I push both changes to an `anthropic_beta_telemetry_destination`?**

Edit `headers_wo` in the configuration, and also change `headers_wo_version`. Terraform never stores `headers_wo`, the write-only map of request headers, so it cannot tell when the map changes. The version argument is the signal that tells the Anthropic Terraform provider to act. It can be any number, and it is not sent to the API itself.

```terraform
headers_wo_version = 2
```

If the number was 1 before, the change to 2 makes the provider send every configured header to the API in place and remove the others. The same step covers adding, changing and removing headers, so keep every header you still want in the map.